**Worked Example: A Company Overview Quadrant in PptxGenJS**

The fsi-strip-profile skill (investment-banking plugin, anthropics/financial-services repository) requires bullets for all body text and never paragraphs. Each slide section gets one textbox holding all of its bullets, since separate textboxes per bullet cause alignment issues. Here is a shortened version of the skill's own sample:

```javascript
slide.addText(
  [
    { text: 'Headquarters: Austin, Texas; Founded 2003', options: { bullet: { indent: 10 }, breakLine: true } },
    { text: 'Segments: Automotive (85%), Energy (10%), Services (5%)', options: { bullet: { indent: 10 } } }
  ],
  { x: 0.45, y: 0.95, w: 4.5, h: 2.6, fontSize: 11, fontFace: 'Arial', valign: 'top', paraSpaceAfter: 6 }
);
```

Each array item becomes a bullet. The option `bullet: { indent: 10 }` controls indentation, and `paraSpaceAfter: 6` sets the space after each paragraph in points.

The two bullets illustrate the skill's packing techniques. The first joins related facts on one line, and the second uses percentages. The skill also says to always include numbers, to add context such as "EBITDA margin: 25% (vs. 18% industry avg)", and to show YoY (year-over-year) changes.

Under the skill's spacing principles, the header shares the textbox with its bullets. Its Python helper sets `space_after = Pt(6)` after the header and `Pt(3)` between bullets instead of hardcoding gaps. When content overflows, the font drops by 1pt rather than content being removed.

Styling rules complete the quadrant. Titles are left-aligned and in title case, not ALL CAPS. Fonts stay consistent everywhere, tables included. Brand guidelines are followed if provided, and Claude is told to research the company's actual brand colors by web search before creating slides rather than guessing them.